A backend contractor has the inventory exercise working locally and now needs his editable copy hosted, but he is unsure which file actually gets published. In the StockPilot workshop from Anthropic's Code with Claude 2026, one command handles hosting:

```bash
uv run deploy starter
```

In about 20 seconds it uploads 5 data CSV files, the legacy tool module and 5 skills, then creates the agent and its environment on Claude Managed Agents, or updates them if they already exist. It ends by printing a Console URL, where he can see the system prompt, the tool list and the attached skills. The file being pushed is `agents/starter/agent.py`, so that is where his edits belong. The `agents/before/` folder holds the original agent; it is read-only and runs locally on the raw Messages API.